**Code review: a chart integrity check that fails on the Claude API**

The pull request uses Claude's code execution tool, which runs commands in a sandboxed container, to draw a PNG chart. The prompt requests the command below. The application then compares the printed hash with that of the file downloaded through the Files API.

```bash
python /tmp/plot.py && mkdir "$OUTPUT_DIR/charts" && cp /tmp/chart.png "$OUTPUT_DIR/charts/" && sha256sum /tmp/chart.png
```

**Comment 1: the subdirectory.** `$OUTPUT_DIR` is a new, empty directory for each `bash_code_execution` call, and capture at command completion covers its top level only. A PNG inside `charts/` stays in the container and yields no `file_id`.

**Comment 2: add a listing.** The tool description tells the model to share files through `$OUTPUT_DIR`, but the list of captured files isn't sent to the model. Since the app relies on this chart, prompt for the copy and `ls` together:

```bash
python /tmp/plot.py && cp /tmp/chart.png "$OUTPUT_DIR/" && ls "$OUTPUT_DIR"
```

**Comment 3: where to read the ID.** The command arrives as a `server_tool_use` block named `bash_code_execution`, answered by a `bash_code_execution_tool_result` with the same ID in `tool_use_id`. Its `bash_code_execution_result` content has `stdout`, `stderr`, `return_code`, and a `content` list. The `file_id` entries are in that list.

**Comment 4: drop the hash comparison.** On the Claude API, supported images, video, and audio generated in the sandbox carry C2PA Content Credentials, a signed metadata manifest, when downloaded through the Files API. This happens with no change to the request or to response handling. The manifest adds a few kilobytes, so the downloaded PNG differs in size and checksum from the container's copy, while the visible chart is unchanged.